**What overrides `defaultModelEffort`**

`defaultModelEffort`, the Claude Desktop on 3P (third-party) key that sets the default model's starting effort level (since version 2.110.0), does not always have the last word. A user's own effort choice for that model still applies, unless `alwaysStartWithDefaultModel` is on, which starts each new conversation or task on the default model and effort. In Code, the part of the app where Claude writes and runs code, the `CLAUDE_CODE_EFFORT_LEVEL` environment variable or `effortLevel` in Claude Code's settings takes priority over the key.